**Preparing an older proxy for new certificates**

A factory's maintenance software calls the Claude API through an aging outbound proxy that speaks TLS 1.2. The proxy also pins certificates, accepting only ones it has been told to expect. The developer wants to avoid connection failures as Anthropic's certificates change.

The TLS certificates for the Claude API, the Claude Console, and claude.ai are changing to P-384 keys. Most clients need no changes, but this setup calls for two checks.

First, a client or proxy that uses TLS 1.2 without P-384 should enable TLS 1.3 or P-384 now. TLS 1.3 is the recommended choice, and the Claude API will require it in the future, so enabling only P-384 leaves a later upgrade to do. Second, anyone who pins Anthropic's certificates should check those pins. The developer reviews the proxy's protocol support and its pin list.